For Claude to attach a file to a web form, flipping the enable flag is one step of four. The driver that operates the browser needs its own implementation of the action. An approval callable goes in `confirm`, or construction fails with a configuration error. A policy for files goes in `filePolicy` (`file_policy` in Python); without it, the SDK refuses every upload that gives a path or a document ID. The flag itself, in TypeScript, is:

```typescript
configs: { file_upload: { enabled: true } }
```

Together these activate `file_upload` in the beta browser toolset of Anthropic's TypeScript and Python SDKs.